**After we upload our answer to an EFS review case, could Anthropic overwrite or remove it? Also, where does the file go?**

Anthropic's roles in the Enterprise Frontier Safeguards (EFS) storage stack can read your responses, but no role can write, change or delete them.

Put each response under `review-responses/` in the S3 bucket and let the bucket's default encryption apply. A response encrypted under a different KMS key is unreadable to Anthropic.

Whoever uploads needs, on top of the read permissions for review files, `s3:PutObject` on `review-responses/*`, plus `kms:GenerateDataKey` and `kms:Decrypt` on the bucket's key. Those grants go in that person's own IAM policy.